**Replacing screenshots with read-only access**

Every quarter, Priya, an internal finance auditor at a retailer, asks the Claude administrator for screenshots of seat counts and billing addresses. The administrator won't hand over billing control for fear of accidental edits, and the screenshots go stale quickly.

On a Claude Enterprise plan, the "Can view" admin permission level fits this case. A member with it sees the same pages and settings as someone who can manage that area, but every control is disabled or shown as read-only. It suits finance auditors, compliance reviewers, security teams, and anyone who needs to see the configuration without changing it.

The administrator creates a custom role in Organization settings > Roles, sets Billing to "Can view" on the Permissions tab, assigns the role to Priya's group, and sets her role to "Custom."